Dana runs a two-person advisory practice and has a quarterly review with a retired couple on Thursday. She wants one document that she can read in about ten minutes, laid out the same way each time. The `/pre-meeting` skill in Anthropic's Claude for Financial Advisors plugin builds that client review prep doc. After an unnumbered Executive Summary and Data Note, it has eight numbered sections in this order:

1. Client Snapshot
2. Relationship Signals
3. Since We Last Met
4. Portfolio Review
5. Planning Opportunities
6. Proposed Agenda
7. Talking Points & Anticipated Questions
8. Action Items (draft — confirm in meeting)

Dana gives Claude the household name or email address and the timeframe of the review. The skill tells Claude to keep the headings of its template as written, so the doc follows that order.